Risk scenarios, vendor custom fields and third-party tickets in Vanta each have a tool named for them: `createRiskScenarios`, `createTPRMVendorCustomFields` and `createThirdPartyTicket`. The three belong to the tool list of the Vanta connector, a plugin in the Claude marketplace that reads from and manages a Vanta trust management program. Access to them is conditional on the user's permissions and on the features the connected organization has enabled.